# Offline and live eval runs in the single-agent-loop-kit support-desk example

The support-desk example in anthropics/single-agent-loop-kit has an eval runner, `evals/run_eval.py`, and a set of nineteen tasks. The runner can use an offline stand-in model or a real Claude model, and the two kinds of run answer different questions.

**What each needs.** The offline run is started from `single-agent-loop-kit/examples/support-desk` and asks for nothing beyond Python 3.10 or newer:

```bash
KIT_MODEL=fake python3 evals/run_eval.py --variant smoke
```

A live run needs the Anthropic SDK, a credential and a model id.

**What each costs.** The stand-in is free. Live runs spend real tokens, at around a hundred model calls for one pass over the nineteen tasks. Three diagnostics tasks are the expensive ones, because they reach a device log that is 900 lines long.

**What each proves.** The smoke run confirms the plumbing and is not scored, since the stand-in works from keyword rules. Those rules were written for the app as it ships, so the stand-in has no way to pick a tool or a route that a later change introduces. An offline run made after a change therefore shows only that the old paths still work. To exercise a new path before paying, the runbook points to unit tests with a scripted model.

**The smallest live check.** Ahead of the full run, the runbook makes two paid probe calls, one on a light task and one on a heavy task:

```bash
python3 evals/run_eval.py --variant probe --only t08
python3 evals/run_eval.py --variant probe --only t09
```

This pair shows that the credential and the model work, and it yields the first real token counts.